**Q: I'm new to Claude plugins and was curious what the Workday one exposes. Which tools come with it?**

The Workday plugin in the Claude marketplace is called Sana from Workday, a connector that brings Workday agents, data and actions into Claude. Its listing names four tools:

```
get_workday_plugin_run_status
send_a2ui_action_to_workday_plugin
send_action_to_workday_plugin
send_query_to_workday_plugin
```

Three of the names start with `send_` and end in `_to_workday_plugin`, and the remaining one, `get_workday_plugin_run_status`, starts with `get_`. Note that `send_a2ui_action_to_workday_plugin` and `send_action_to_workday_plugin` are listed as two separate tools despite their similar names. According to the listing, each request made through the connector follows the roles, permissions, approval chains and audit controls already configured in Workday.